**Telling people apart from automated sessions**

Marcus runs a preview-deployment service. He wants sessions started by engineers to get their own preview slot, while sessions that no individual started share one common slot. He had been planning to guess from the time of day.

In a Claude Code self-hosted environment (public beta on Team and Enterprise plans), the session token in `CLAUDE_CODE_SESSION_ACCESS_TOKEN` states this outright. Its `act.sub` claim takes one of two forms. It is `user:<id>`, the creating user's Anthropic user ID, when a person created the session. It is `agent:<id>` when the organization's service identity created it, which is how Claude Tag channel sessions start.

Marcus verifies the token first and then branches on the prefix. In Python with PyJWT, where `payload` is the result of `jwt.decode`:

```python
act = payload.get("act") or {}
creator = act.get("sub") or ""
if creator.startswith("agent:"):
    slot = "shared"
elif creator.startswith("user:"):
    slot = creator
else:
    raise ValueError("unexpected creator subject")
```